**Q: The last few hours on my usage dashboard always look too low. I thought the Enterprise usage report was real time?**

It isn't: the data behind the legacy endpoint `GET /v1/organizations/analytics/usage_report` is typically refreshed every 4 hours. Each response includes `data_refreshed_at`, the timestamp of the newest refresh the request reads, and any time bucket that lies beyond it is incomplete. For stable results, set the `ending_at` query parameter, the exclusive end of the range, to that value or earlier. In practice, read `data_refreshed_at` from one response and use it as the cutoff for the query that feeds your chart. Values before the cutoff can still be revised until about 7 days after the end of their calendar month. Access requires a Claude Enterprise plan and the `read:analytics` scope.